**Q: What kinds of services can procedure-coding handle? Our encounters are a mix of visits, labs, scans and supplies.**

All four of those types fall within the stated scope of the procedure-coding skill in the Claude for Healthcare plugin. It covers E/M, procedures/surgery, lab/path, imaging and medicine services. On the HCPCS Level II side, it covers supplies, devices, observation services and screening services, which need the `hcpcs_codes` MCP connector. CPT Category II tracking codes are in scope as well, with one condition: they are gated to a quality-reporting context. The plugin is experimental and should not drive patient-care or coverage decisions without qualified human review.